Two colleagues at a publishing firm report the same symptom to their IT administrator, Owen: instructions enabled on claude.ai don't reach their Claude Code terminals. Both are signed in, and both tried `CLAUDE_CODE_SYNC_SKILLS`. One works on a managed laptop, and the other launches Claude Code from a wrapper script.

Owen has two settings-related causes to check. A Claude Code terminal session doesn't sync claude.ai skills when managed settings lock skills to plugin sources. It also doesn't sync when it is started with a `--setting-sources` list that omits `user`. Both restrictions hold with or without `CLAUDE_CODE_SYNC_SKILLS`, so the variable can't override them. For the laptop, Owen reviews the organization's managed settings for the plugin-only lock. For the wrapper script, he adds `user` to the `--setting-sources` list.